**Q.** Bedrock Converse + Claude. Need to set a system prompt, then add more instructions at turn 5. Possible?

**A.** Converse handles the first half of that. Amazon Bedrock's Converse API takes system instructions for Claude in its top-level `system` parameter. Adding system instructions once the conversation is under way calls for the other API on the `bedrock-runtime` endpoint, InvokeModel. The feature there is called mid-conversation system messages, and it has a model condition: only select models support it, and Claude Sonnet 5 isn't among them. Check your model against the feature's availability list for Amazon Bedrock (`bedrock-runtime`) before you move the turn-5 instructions to InvokeModel.